Interactive viewers, comments and the LaTeX editor in Claude Science (beta) depend on one organization setting in a HIPAA organization, which is **Artifacts**. An Owner confirms that it is on, and also confirms that **Skills** is on in **Organization settings**. The check matters because either may have been switched off when the unified HIPAA configuration was applied. A review of what the Business Associate Agreement (BAA) covers should come before enabling them.